**Q: TypeScript, `@anthropic-ai/sdk`. Where's the actual answer inside the object Claude sends back?**

It sits in `message.content`, which holds content blocks, the individual items that make up the reply. Every block has a `type`. Walk through them with `for (const block of message.content)`, keep the ones where `block.type === "text"`, and take the string from `block.text`. Here is a full request to `claude-opus-5-6` with the Anthropic TypeScript SDK, followed by that loop:

```typescript
import Anthropic from "@anthropic-ai/sdk";

const client = new Anthropic();

const message = await client.messages.create({
  model: "claude-opus-5-6",
  max_tokens: 1000,
  messages: [{ role: "user", content: "How does a heat pump work?" }]
});

for (const block of message.content) {
  if (block.type === "text") {
    console.log(block.text);
  }
}
```

Swap `console.log` for whatever your program does with the text, and leave the type comparison in place.